**Worked example: "turn this into a skill"**

Suppose a user has spent a conversation with Claude reshaping a set of files, correcting Claude twice along the way, and then writes, "turn this into a skill." The `skill-creator` skill, part of the skill-creator plugin in Anthropic's anthropics/claude-plugins-official repository, describes how Claude should proceed.

Its "Capture Intent" step sends Claude to the conversation history first. From there Claude extracts the tools that were used, the order of the steps, the user's two corrections, and the input and output formats it observed. That material helps answer the step's four questions:

1. What should this skill enable Claude to do?
2. When should this skill trigger? (what user phrases/contexts)
3. What's the expected output format?
4. Should we set up test cases to verify the skill works?

The history may leave gaps that the user has to fill, and the user should confirm before Claude moves on.

"Interview and Research" comes next. Claude raises edge cases, input/output formats, example files, success criteria and dependencies without waiting to be asked, and it writes no test prompts until these are ironed out. It also checks which MCPs are available. If they are useful for tasks such as searching docs or finding similar skills, Claude researches in parallel through subagents when it has them and inline when it does not, so that less work falls on the user.

Wording matters throughout, since users differ widely in how much coding jargon they know. If this user has given no serious sign of knowing the word "assertion," Claude should explain it before relying on it, and the same holds for "JSON." By default, "evaluation" and "benchmark" count as borderline but OK.